**Q: Isn't "Claude Models on Google Cloud (Anthropic managed)" just the new name for Claude on Vertex AI?**

No. Vertex AI's newer name is Google Cloud's Agent Platform, and Google manages that service. Claude Models on Google Cloud (Anthropic managed) is a separate offering: the Claude API, operated by Anthropic and billed through Google Cloud. It also differs from the Claude API that you buy from Anthropic directly.

For Claude Desktop on 3P (Claude Desktop set up for third-party inference), these are three distinct options, and each has its own deployment path. Check which service your organization actually uses before you start. If it's the Agent Platform or a direct Claude API purchase, follow the deployment steps for that option instead of the Anthropic-managed ones.